**Advisor nudge on a browse workload**

The turn-2 nudge, a user message placed before an executor model's second assistant turn to remind it of Claude's beta advisor tool, carried no performance cost on one workload in Anthropic's tests. On a browse workload with a baseline advisor call rate of 86 percent, it raised advisor use and left task performance intact. That outcome was not universal: where the first advisor call normally came at turn 7 or later, the same nudge correlated with a 3 to 4 percentage-point drop, so measure call timing on your own workload before adopting it.